Finding out what changed in a release of the Zoom Video SDK for iOS means looking outside the downloaded package, because the archive does not include changelog content. Release details live on the developer support portal instead. This is the account given by "iOS Versioning and Compatibility", the iOS versioning reference of the Zoom plugin's video-sdk skill in anthropics/knowledge-work-plugins, which examined `zoom-video-sdk-iOS-2.5.0.zip` and counts the missing changelog among the items of drift to watch.